A `for` loop placed directly over `client.messages.create(..., stream=True)` is the smallest low-level streaming program in the Anthropic Python SDK. Each item it yields is a raw Claude API event, and `event.type` names the kind of event.

```python
for event in client.messages.create(
    model="claude-opus-5-6",
    max_tokens=64000,
    messages=[{"role": "user", "content": "Write a story"}],
    stream=True,
):
    print(event.type)
```

This loop prints event types rather than the story's text. The SDK accumulates no final message for a stream opened this way.